Two similar three-letter names caught the eye of a product lead at a solar-installation quoting company, who asked whether the second could become another tier for installers and get its own dashboard column.

The names are `programs.efs` and `programs.edc`, and on Claude Platform only the first concerns this company's customers. `programs.edc` reports Enterprise Data Controls, which a platform can't offer to its customers. That rules out the tier, and it means the field doesn't apply when tracking customers' Enterprise Frontier Safeguards (EFS) status.

EFS is the program the platform does offer, and `programs.efs` is where its status is reported. The dashboard retrieves each installer's user profile with `GET /v1/user_profiles/{id}`, reads the overall `status` (`pending`, `active`, or `rejected`) and the `features` from `programs.efs`, and leaves `programs.edc` out of its columns and its logic.